**`ui_state_update` and `component_instance` WebSocket messages**

`ui_state_update` and `component_instance` are server-to-client WebSocket messages in the email agent demo of anthropics/claude-agent-sdk-demos. The server sends `ui_state_update` when UI state, the persistent data behind a custom component, is updated. It sends `component_instance` to deliver a component instance for the client to render. Their TypeScript shapes are:

```typescript
{
  type: 'ui_state_update',
  stateId: string,
  data: any
}

{
  type: 'component_instance',
  instance: ComponentInstance,
  sessionId: string
}
```